**Not intent, but still influential: outside content in Managed Agents permission checks**

A message from another session thread does not speak for the developer, and neither does an MCP server's response, a fetched webpage or a tool result. The server in Claude Managed Agents weighs such content as something to assess and does not obey it. It can still read all of it, so wording inside may shift a verdict, possibly toward letting a call run. This applies to tools under the `auto` permission policy, which evaluates each call on the server.